**Writing an internal note before rollout. What should it say about the status, header and terms of Resumable Messages, and does our old stop handling still apply?**

Resumable Messages is in beta on Claude Platform, and its beta header is `resumption-2026-10-08`. It's provided under your agreement with Anthropic, such as the Commercial Terms of Service, together with the Beta Services section of the Service Specific Terms.

Your existing stop handling may need changes. For any request that enables Resumable Messages, the feature's troubleshooting fixes replace the steps that other features describe for the same stop. Those fixes apply to requests that enable the feature, so have your recovery code check whether the request turned it on.